**`subagent_type` matching and ignored plugin folders (Claude Code 2.1.140)**

`subagent_type`, the value the Agent tool matches on in Claude Code, became case- and separator-insensitive in version 2.1.140. For example:

```
"Code Reviewer"  ->  code-reviewer
```

Plugins also started issuing a warning in that version. It appears when a default component folder, such as `commands/`, is silently ignored because `plugin.json` sets the matching key. The warning is shown in `/doctor`, `claude plugin list` and `/plugin`.